"I already have a key for this environment, so why not reuse it?" asks the developer of a public library's cataloguing agent. He wants to check how much work is waiting, and the `sk-ant-oat01-...` value that his worker uses is close at hand.

That value is the environment key of a Claude Managed Agents self-hosted environment, stored as `ANTHROPIC_ENVIRONMENT_KEY` so that the worker can poll Anthropic's work queue. It does not authenticate the work-queue `stats` and `stop` calls. Those two are control-plane calls: they take the API key in `x-api-key`, plus the `managed-agents-2026-04-01` beta header.

Where he sends them from also matters. The API key is organization-scoped, and the agent's tools execute on the worker host. Issuing `stats` and `stop` from another machine keeps that key out of reach of agent tool calls.